A push notification has to fit on a lock screen, and a text message shows Markdown symbols as plain characters rather than bold words or bullets. A developer whose Claude Platform app sends replies to places like these needs to tell Claude how long the reply may be and whether bold text or lists are permitted. Instructions about a reply's appearance, including its length and its use of Markdown, make up the part of the prompt known as the output format.